Pricing a premium tier for an editor plugin that implements features on request, a product lead wants to know what a step up in model would cost each time a user clicks "run."

Anthropic's internal agentic-coding benchmark gives a reference point for two Claude Platform models, both at `medium` effort (effort is the setting that trades cost against intelligence). Claude Opus 5.5, for which `medium` is the default, scored 86.6% for $0.84 USD per attempt. Claude Fable 5.2 scored 88.9% for $1.34 USD per attempt, and that score comes from a single run.

These costs are per attempt, whether or not the attempt succeeds, so they are not cost per completed task. The lead runs both models on real feature requests to get that figure, after first checking the data retention requirements of Claude Fable 5.2.